**Unresolved limits on the entity behind a profile**

When Anthropic has placed a limit on the entity that a user profile represents and the limit is not yet resolved, the beta User Profiles API reports it with a `type`. A `type` of `ban` corresponds to `BetaUserProfileEnforcementActionBan`, and `restriction` corresponds to `BetaUserProfileEnforcementActionRestriction`. Because further types may be added, any unfamiliar value is to be treated as `restriction`. The union that covers both variants is named `BetaUserProfileEnforcementAction`.